`build-agent` is a skill in Anthropic's Small Business plugin, stored at `small-business/skills/build-agent/SKILL.md` in the GitHub repository anthropics/knowledge-work-plugins. It takes a task that a business owner keeps doing by hand and turns it into a named, reusable skill, which the owner can trigger by name or put on a schedule. To do so, it watches the owner do the task once or listens to a description, works out what varies and what stays fixed, writes the skill with approval checkpoints, registers it with the plugin's router and shares it with the team.